**We run a Claude Fable model for extraction and another Claude model for summaries, both with structured outputs. What does moving the org to CMEK do to each?**

The two are treated differently. In a Claude Platform organization that uses customer-managed encryption keys (CMEK), structured outputs are turned off for Claude Fable and Claude Mythos models, so your extraction service loses the feature. That includes `strict: true` on tools, so switching to strict tools on the same model is no workaround. If the summary service runs on a model that is neither Claude Fable nor Claude Mythos, the restriction doesn't apply, and the data that structured outputs store at rest is encrypted with your key.